**Q: I see a default page size of 20 for listing a federation rule's workspaces. We have more workspaces than that, so do I need to raise it to avoid missing some?**

No change is needed. On the Claude API's List Federation Rule Workspaces endpoint (`GET /v1/organizations/federation_rules/{federation_rule_id}/workspaces`), `limit` is an optional numeric query parameter described as the number of results per page, with a default of 20, a minimum of 1 and a maximum of 100. On this endpoint it has no effect: all workspace enablements come back in one response whatever `limit` you send. Note that the response covers explicit per-workspace enablements only, and that the call requires an `org:admin` OAuth access token, not an Admin API key.